**Where does my OAuth client secret go?**

*My MCP server's OAuth app has a client secret. The Claude Managed Agents vault example I copied has `"token_endpoint_auth": {"type": "none"}`. What should mine say?*

In an `mcp_oauth` credential, `refresh.token_endpoint_auth` is a discriminated union: its `type` determines the other fields. There are three shapes.

| Shape | Use when |
|---|---|
| `{type: "none"}` | Public OAuth client with no secret |
| `{type: "client_secret_basic", client_secret: "..."}` | Confidential client, secret sent via HTTP Basic auth |
| `{type: "client_secret_post", client_secret: "..."}` | Confidential client, secret sent in the request body |

Your app has a secret, so it is a confidential client and `none` is the wrong choice. Pick `client_secret_basic` or `client_secret_post` according to how the secret should be sent to the token endpoint.